# Self-Test: True or False on the Claude Files API

Decide on each statement, then read the answer.

**1. The Files API only uploads files.**
False. Besides uploading, it lets Messages requests reference a file by `file_id` (the unique ID given at upload), downloads files that skills or the code execution tool created, and manages files through list, retrieve and delete operations.

**2. It pairs well with the code execution tool.**
True. It is particularly useful there in both directions. Datasets and documents go in as inputs, and results such as charts are downloaded afterward.

**3. The upload response names its identifier `file_id`.**
False. The file object calls it `id`, with a value such as `"file_011CNha8iCJcU1wXNR6q4V8w"`. You pass that value as `file_id` in later requests.

**4. The upload response reports the file's size and MIME type.**
True. Its fields are `id`, `type` (set to `"file"`), `filename`, `mime_type`, `size_bytes`, `created_at`, `downloadable` and `expires_at`. The last of these can be `null`.

**5. An uploaded image can be referenced by ID on any current Claude model.**
True. Images are supported on all current Claude models, and a `file_id` reference in a Messages request works wherever the model supports that file type.

**6. The guarantee for images can be assumed for PDFs.**
False. Model support for PDFs, and for other file types used with the code execution tool, is listed with those features and has to be checked there.